**`MCP_INSPECTOR_API_TOKEN` (MCP Inspector web backend)**

`MCP_INSPECTOR_API_TOKEN` is an environment variable read by the web backend of the MCP Inspector, the server process behind the Inspector's web client. It pins the backend's session token to the value you supply. When no token is pinned, the backend generates a random token on every launch. The v1 name for this setting, `MCP_PROXY_AUTH_TOKEN`, is deprecated and is used only when `MCP_INSPECTOR_API_TOKEN` is unset.

```bash
MCP_INSPECTOR_API_TOKEN=my-fixed-token mcp-inspector --web
```